"Bedrock supports it" is an incomplete argument when the model in question is Claude Fable 5.2 or Claude Mythos 5.2. A platform-wide status describes Amazon Bedrock in general, whereas these two models are limited to a single endpoint with gaps of its own. Before relying on a feature with either model, look up what is missing on the documentation page of that endpoint, which is named `bedrock-runtime`.